Cutting off model requests from a departing user's open Claude Desktop 3P app calls for ending their access at the inference provider or at the identity provider. The app that is already open carries on otherwise, and provider access stays in place. That extra step is needed because removal from the organization in the Enterprise Admin Console leads Anthropic to revoke the Claude Desktop sign-in to that organization but leaves the provider access untouched.